Kofi starts Claude Code with `--chrome` to check a pricing page, but Claude has no browser to work with. His organization's Owner insists the browser setting is switched on. When Kofi runs `/chrome`, he sees:

```text
Claude in Chrome is disabled by your organization's policy
```

His organization has Zero Data Retention (ZDR) enabled for Claude Code, and under ZDR the Claude in Chrome extension, which gives Claude Code its browser automation, isn't available in Claude Code. It stays off even if an Owner turned it on in **Organization settings > Claude in Chrome**, and even if a user passes `--chrome`. Neither Kofi's flag nor the Owner's setting overrides it. He can still use the Claude in Chrome extension outside Claude Code, where his organization allows that.